Diligence issue extraction, in the M&A module of Anthropic's `corporate-legal` plugin, reads virtual data room (VDR) documents and extracts issues in house format. It applies materiality thresholds as it works. If the threshold calls for only the top N documents by value, the skill does not read every document. It is invoked with this command:

```
/corporate-legal:diligence-issue-extraction [folder]
```